Before approving a deployment, a software architect at a brokerage asks a basic design question. The agent will read call transcripts and company announcements written by outsiders, so how does it keep that text away from the parts that query market data or write files?

The Earnings Reviewer managed-agent template in Anthropic's `anthropics/financial-services` repository treats earnings transcripts and press releases as untrusted input, and it answers with three-tier isolation. The first tier, `transcript-reader`, is the only one that touches those documents. The second, `model-updater` together with the Orchestrator, holds the read-only FactSet and Daloopa connectors. The third, `note-writer`, is the Write-holder that produces the output files. Neither the second nor the third tier touches untrusted documents, and each tier has its own list of tools and connectors.